Traffic for Claude Models on Google Cloud (Anthropic managed) keeps going to its Google Cloud base URL even after you export a different address under Anthropic's general variable. The SDK client disregards it, and so does the `ant` CLI for these requests, which also doesn't route them to the value of its `--base-url` flag. To change the destination, set `ANTHROPIC_GOOGLE_CLOUD_BASE_URL` or pass `--google-cloud-base-url`. The variable that has no redirecting effect here is `ANTHROPIC_BASE_URL`.